**Q: We already have a service account in our Anthropic organization. My understanding is that I can bring it under Terraform by its ID instead of creating a new one. Correct?**

Correct. The `anthropic_service_account` resource in the Anthropic Terraform provider supports import, and the `terraform import` command takes the service account's ID:

```shell
terraform import anthropic_service_account.example_service_account '<service_account_id>'
```

Replace `<service_account_id>` with the ID of the existing service account. The first argument is the resource address, where `example_service_account` is the label used in the documentation's example resource block. Trying to create a new service account with the same name would not work, because names are unique within the organization and a duplicate returns 409.